**Q: Sample bodies for Snowflake's statements endpoint include `"resultSetMetaData": { "format": "jsonv2" }`. I suspect I can drop that. True?**

True. The snowflake-api skill's reference in Anthropic's claude-tag-plugins repository notes that the `/api/v2/` endpoints of the Snowflake SQL API ignore the request field `resultSetMetaData.format`, and it advises not bothering to set it. Whatever you send, or if you send nothing, the response reports its format as `"jsonv2"`:

```json
"resultSetMetaData": {
  "numRows": 1234,
  "format": "jsonv2"
}
```

Removing the field from the body of `POST /api/v2/statements` has no effect on the results you get back.